**How the legal-clinic setup interview feeds the rest of the plugin**

Anthropic's legal-clinic plugin, kept in the GitHub repository anthropics/claude-for-legal, is built for law school clinics, where supervised students give free legal help. Its starting point is the `/legal-clinic:cold-start-interview` skill, which the supervising attorney runs. The skill's opening presents it as a one-time clinic setup lasting ten to fifteen minutes. It asks about practice areas, jurisdiction and supervision style, and then about the clinic handbook, filing guides and local court rules. What it learns feeds `/ramp`, the onboarding that students run at the start of each semester, and every other command in the plugin.

Each early part of the interview supplies a particular set of commands. Part 1 asks for the practice area: immigration, housing, family law, consumer protection, criminal defense, civil rights or other. A clinic may name several. The answer goes to `/client-intake` and `/draft`, since every area has an intake template and document templates of its own.

Part 2 records the state, the county or district court or courts where cases land most often, and any local rules or standing orders that depart from state defaults. Four commands depend on it: `/draft`, `/research-start`, `/memo` and `/deadlines`. Jurisdiction matters to them because it determines filing formats, research scope and default deadline calculations.

Part 3, which the skill calls "the key design question", concerns how tightly student work is reviewed. The professor picks a formal review queue, configurable flags with informal review, or a lighter-touch model. That choice feeds `/supervisor-review-queue` and the logic that triggers flags in `/draft`, `/client-letter` and `/status`. It is not permanent, because the professor can change it later by editing CLAUDE.md, the configuration file that the interview writes.